**Q: I assumed the escape timestamp on a claude-for-manufacturing NCR is simply the time the inspector found the defect. Correct?**

No, those are two separate timestamps. In the plugin's nonconformance report (NCR) contract, `found_at` is when the defect was found. `escape_detected_at` is when containment first placed parts at or past a customer. That same condition, parts at or past a customer, is what makes `escape_occurred` true, and once it is true both `escape_detected_at` and the `affected_customers` list become required. The choice of timestamp matters because `escape_detected_at` opens the escape-to-RFQ (request for quote) window in Chain 5, the chain that runs from supplier escape to alternate source.